A script run by a Claude Code plugin hook doesn't need user configuration values handed to it as arguments, because Claude Code places them in the hook process's environment. Each value that the user supplied for the plugin's configuration arrives as its own variable, named `CLAUDE_PLUGIN_OPTION_<KEY>`. Two more variables are present in every plugin hook process alongside those: `CLAUDE_PLUGIN_ROOT` and `CLAUDE_PLUGIN_DATA`.